**Letting Claude reach your product or data**

When a Claude plugin has to work with information or functions that live in your own product, Claude needs a path to them. You provide it by building an MCP server and hosting it yourself, and then adding a piece to the plugin that points at that server. This piece is the MCP connector, and the need for product or data access is the reason to include it.